**Q: I'm building a React Native app that embeds Zoom meetings, and I work with Claude. Is there a quick API summary for this in Anthropic's plugin repos?**

Yes. Anthropic's `knowledge-work-plugins` repository on GitHub contains the Zoom plugin, a partner-built Claude plugin for planning, building and debugging Zoom integrations. It includes a file titled "Wrapper API Reference (React Native package)" for the Zoom Meeting SDK's React Native package, located at `partner-built/zoom-plugin/skills/meeting-sdk/react-native/references/wrapper-api.md`.

That reference has four parts: the init config fields, the wrapper's methods with their return types, highlights of the config for joining a meeting, and highlights of the config for starting one. The join and start parts each separate required fields from optional ones.